**The NuGet package `Anthropic`**

`Anthropic` is the name of the NuGet package that delivers the official Anthropic SDK for C#, the library that connects C# applications to the Claude API. The package holds that official status as of version 10 and later. Its version number matters, because releases 3.X and below under the same name belonged to a different project, the tryAGI community-built SDK.

```bash
dotnet add package Anthropic
```